An Enterprise Admin API key with the `read:academy` scope can call the Admin API endpoint for Claude Academy enrollments. Added on December 21, 2026, for Claude Enterprise organizations, the endpoint reports which members took which Claude Academy courses and who completed them. There is one exclusion: the endpoint isn't available to organizations that have HIPAA readiness enabled.